`ambiguous`, `gold_suspect`, `answerable_from_memory`, `grader_too_strict`, `grader_too_lenient`, `trivially_cheatable` and `other` are the seven issues on which a per-case LLM auditor, one model call reviewing a single case of a Claude eval, answers yes or no. The prompt introduces them with this line:

```
For each issue answer yes/no with a one-line reason if yes:
```

A "no" needs no explanation, while a "yes" carries one line of reasoning. The `other` flag catches anything else that would make the case's result misleading.